**In the anthropics/skills starter template, the description only needs to say what the skill is, right?**

That covers only half of what the placeholder asks for. In `template/SKILL.md`, the starter file for a skill in Anthropic's anthropics/skills repository on GitHub, the `description` field's placeholder text says to replace it with a description of the skill and also when Claude should use it. A skill here is a folder of instructions, scripts and resources that Claude loads dynamically for specialized tasks. The YAML frontmatter, the metadata block between the `---` lines, looks like this:

```yaml
---
name: template-skill
description: Replace with description of the skill and when Claude should use it.
---
```

The other field, `name`, also carries a placeholder, and its value is `template-skill`.